A trade journalist writing about security vendors wonders why one startup made such a point of the route its software takes to reach its AI model. The startup is Kai, and the route it chose for Claude is Amazon Bedrock.

The Kai case study on claude.com explains that Kai builds for Fortune 500 and Global 2000 enterprises. The vulnerability data, asset metadata, and environment context those customers put into the platform come with hard requirements about where it goes and who can access it. Co-founder and CTO Damiano Bolzoni said that for a security platform handling sensitive data at Kai's scale, the access path "is a security decision in its own right." He added: "Bedrock gave us the access controls, monitoring, and compliance framework that made autonomous execution at enterprise scale something our customers could approve, not just evaluate."